**I'm starting a Rust service where Claude triggers jobs that take minutes. Before writing the loop, what do I configure on the client and in the tool list?**

Two things for async tools, the Messages API feature that lets you answer a slow call as running and deliver its result later. Build the client with 10 retries, so that a short API overload is less likely to end your loop while a job is running:

```rust
anthropic::ClientBuilder::from_env().max_retries(10).build()?
```

Then declare the wait tool, which async tools require. This version sets the longest single wait to 600 seconds:

```rust
.add_tool(WaitTool20261101::new().max_wait_seconds(600))
```

The API tells Claude that maximum, but it measures no timeout itself. Your Rust code holds the `wait` call and applies the limit. Neither step needs a beta header.